**If `sandbox.network.allowManagedDomainsOnly` is only in our lower-ranked settings file, does Claude Code still lock the domain allowlist?**

Yes. A `true` in any admin source (remote settings, an MDM or OS-level policy, or a managed settings file) turns the lock on, whether or not Claude Code selected that source. `sandbox.filesystem.allowManagedReadPathsOnly` works the same way for read paths.

```json
{
  "sandbox": {
    "network": { "allowManagedDomainsOnly": true },
    "filesystem": { "allowManagedReadPathsOnly": true }
  }
}
```

Once a lock is on, Claude Code builds the locked allowlist as a union over all admin sources. For the network lock, that covers `sandbox.network.allowedDomains` together with `WebFetch(domain:...)` allow rules. For the filesystem lock, it covers `sandbox.filesystem.allowRead`. An entry in a lower-ranked source is therefore part of the allowlist too. The user-writable HKCU registry is not an admin source.